**Auto receptionist endpoints (Zoom Phone API)**

Auto receptionists in the Zoom Phone API are listed with GET and added with POST on the collection path, according to the Zoom plugin's Phone reference. A single one is read, updated or deleted through the path that takes its `autoReceptionistId`. The delete operation, `deleteAutoReceptionist`, deletes a non-primary auto receptionist.

```
GET    /phone/auto_receptionists
POST   /phone/auto_receptionists
GET    /phone/auto_receptionists/{autoReceptionistId}
PATCH  /phone/auto_receptionists/{autoReceptionistId}
DELETE /phone/auto_receptionists/{autoReceptionistId}
```